The rationale for context editing, a beta Claude API feature, rests on two observations: context is a finite resource with diminishing returns, and irrelevant content degrades the model's focus. The feature responds by selectively clearing specific content from conversation history while that history grows. Optimized costs and staying within limits are benefits as well, but the broader aim is active curation of what Claude receives, with fine-grained control at runtime.